`client.organization.workspaces.rate_limits.update()` in the Anthropic Python SDK changes a workspace's limits for one group through the Rate Limits API, using Admin API credentials. The rate limit ID (`rlt_...`) is the positional argument, while `workspace_id` and `limits` are keywords. This call sets requests per minute to 2,000 and uses `None` to clear the input-tokens-per-minute override. It isn't available on Claude Platform on AWS.

```python
client = anthropic.Anthropic()

entry = client.organization.workspaces.rate_limits.update(
    "rlt_01NwFawrTvAijwqn8AjKVBPS",
    workspace_id="wrkspc_01JwQvzr7rXLA5AGx3HKfFUJ",
    limits=[
        {"type": "requests_per_minute", "value": 2000},
        {"type": "input_tokens_per_minute", "value": None},
    ],
)
```